# Flash cards: refusal fallback identifiers in each Claude SDK

Each card names a language. The answer gives the beta middleware that retries refused Claude requests on fallback models, how to create its state object, and how to pass that state.

**Java**
The middleware is `BetaRefusalFallbackInterceptor`. Create the state with `BetaFallbackState.create()` and attach it through `RequestOptions.builder().fallbackState(state)`.

**Ruby**
The middleware is `Anthropic::BetaRefusalFallbackMiddleware`. The state comes from `Anthropic::BetaFallbackState.new` and travels as `request_options: {fallback_state: state}`.

**Python**
The class is `BetaRefusalFallbackMiddleware`, and the state wraps the call:

```python
state = BetaFallbackState()
with state:
    ...  # beta Create a Message call
```

**Go**
Call `betafallback.BetaRefusalFallbackMiddleware()`. The state is a pointer to a struct:

```go
state := &betafallback.BetaFallbackState{}
// pass: betafallback.WithBetaFallbackState(state)
```

**PHP**
The name is `RefusalFallbackMiddleware`, the only middleware name without "Beta". The state is `new BetaFallbackState()`, and it has two routes in: the `fallbackState` request option or the constructor's `state`.

**C#**
The middleware is called a handler, `BetaRefusalFallbackHandler`. Build the state with `BetaFallbackState.Create()` and scope it with `using (state.Use())`.

**TypeScript**
The middleware comes from a function with a lowercase first letter, `betaRefusalFallbackMiddleware()`. Pass `new BetaFallbackState()` as the `fallbackState` request option.

**Bonus card: which pairs get confused?**
C# capitalizes `Create()` while Java writes `create()`. Ruby spells the option `fallback_state`, while TypeScript, PHP and Java use `fallbackState`. Python and C# are the two that use a block rather than a request option.